Suppose the decider, the external process that approves requests, asks for the body of a `GET`, `HEAD` or `OPTIONS` request that carries one: the client gets 403 `bodyless_method_body`. Should the decider allow a plain-HTTP request while setting headers, and the proxy was started without `--plaintext-header-set`, the answer is 403 `plaintext_header_set`. A CONNECT whose TLS the proxy would not terminate ends in 403 `opaque_tunnel`. All three values appear in the `X-Deny-Reason` header of srt-proxy, the standalone HTTP proxy of Anthropic's Sandbox Runtime.